Noor sets up laptops for new hires at a design agency. Some get Macs and some get Windows machines, and she prefers to install software through each system's package manager because her setup checklists are already written that way. The developers have asked for Anthropic's terminal coding assistant.

Claude Code, Anthropic's agentic coding tool, is available through two such package managers. Homebrew covers macOS and Linux:

```bash
brew install --cask claude-code
```

WinGet covers Windows:

```powershell
winget install Anthropic.ClaudeCode
```

The names differ between the two: Homebrew uses the cask `claude-code` with the `--cask` flag, while WinGet uses the identifier `Anthropic.ClaudeCode`. Both commands appear among the installation methods in the anthropics/claude-code README, next to the install scripts that it labels as recommended for each platform. Noor adds the `brew` line to her Mac checklist and the `winget` line to her Windows one.